**Q: Tines 3B: which part is Claude's job and which part is Tines'?**

The work is split in two. Claude powers the intelligent applications, agents and workflows that teams build in Tines 3B, the enterprise AI platform listed on the Claude Marketplace. Tines provides the infrastructure and controls that IT and Security teams need to support those applications, agents and workflows at scale. Examples of the controls named in the Tines 3B listing include isolated execution, secure credential handling, and centralized oversight of credentials, execution, usage and costs.